The CrowdStrike Falcon Fusion plugin in the Claude marketplace includes a skill router hook. The hook detects workflow intent and loads the correct skill before Claude starts working. The plugin, which builds Falcon Fusion workflows from natural language prompts, has five specialized skills in all: orchestration, authoring, deployment, execution, and lookup file management.